A solo practitioner likes to reuse one template of questions for everyone she examines, whether the person is on her side, against her or uninvolved. The deposition-prep skill in Anthropic's claude-for-legal litigation-legal plugin tells Claude not to work that way. In Step 1a, Claude is to identify the witness's posture, meaning where the witness stands in relation to the case, "before writing a single question." The skill lists four postures: adverse or hostile, friendly or your own, neutral third-party, and corporate representative (30(b)(6) or state equivalent). The branch comes first because three things depend on it: the form of the questions, the approach to documents, and the use of impeachment material, such as prior inconsistent statements. Her template would give way to a structure chosen for each witness.